Manual signature verification is the Sign in with Claude (beta) approach for apps where no library selects the signing key. The first step is fetching the keys from the `jwks_uri` given in the discovery document. Middle steps check the ID token header's `alg` and select the key that matches `kid` and `alg`. The last step verifies the signature with that key, using a cryptography library for the app's programming language.